Every weekend, a call-center analytics tool scores the week's transcripts against one long rubric through the Claude API. The rubric is already cached, and the developer wonders whether a discount for non-urgent work would cancel the caching savings.

It would not. Batch processing, which handles requests asynchronously, takes 50% off every token in the request, and that includes prompt-cache reads and writes. The batch discount and the caching discount stack, so the rubric should stay cached when the job moves to a batch.

The cost estimate needs one allowance: cache hits inside a concurrent batch are best-effort, so a hit on the rubric is not guaranteed for every transcript. Results arrive within 24 hours, a window that is an expiry and not an SLA, which suits a weekend job that nobody waits on.